The monthly bill for a chemistry tutoring app dropped after its developer lowered the effort setting on its Claude API requests. Repeated eval runs, however, show the tutor now getting more stoichiometry problems wrong. He is tempted to keep the change because the savings look good on a chart.

A change that saves money and gives back accuracy is not an optimization, and the right move is to revert it. Claude API spend is measured in cost per completed task, not cost per token. A cheaper request that fails still bills its tokens, then the retry, then whatever the failure costs downstream.

He reverts the diff and records why: which setting he tried, the pass rate it produced, and the cost per task, each compared with the previous kept configuration. Then he moves on to the next lever on his shortlist.